# Incident review (example): a redirect silenced our Claude Managed Agents webhook

**Setting.** A team uses Claude Managed Agents webhooks (beta) to tell users when an agent session is waiting for input. Their Python SDK handler switches on `data.type`, fetches the session by ID and acknowledges with a `2xx`. Here `event` is the verified, parsed webhook event and `notify_user` is the team's own function:

```python
if event.data.type == "session.status_idled":
    session = client.beta.sessions.retrieve(event.data.id)
    notify_user(session)
return "", 204
```

**What happened.** The team moved the service to a new hostname and made the old URL redirect to it. Notifications stopped. The endpoint was `disabled`, and its `disabled_reason` read `auto-disabled: endpoint URL returned a redirect (3xx)`.

**Why.** Anthropic never follows redirects. Any `2xx` acknowledges a delivery and anything else counts against the endpoint, but a `3xx` is the harsh case: it disables the endpoint on the very first attempt, with no retry. Other failing responses are retried.

**Recovery options considered.**

- *Keep the old URL.* Remove the redirect and re-enable the endpoint in the Claude Console. This works for all three auto-disable causes (redirect, non-public IP address, sustained failures), provided the endpoint hasn't been replaced.
- *Adopt the new URL.* Add a new endpoint with that URL and the same event types, then delete the old endpoint. The replacement has a signing secret of its own, so `ANTHROPIC_WEBHOOK_SIGNING_KEY` must be updated.

The team took the second option because the move was permanent.

**What was not recovered.** Events emitted while the endpoint was disabled aren't replayed. The team fetched the affected sessions through the API to find users who had missed a notification.